**From route name to connector address**

Take a route named `docs`, a tunnel domain of `abc123.tunnel.anthropic.com` copied from the tunnel's page, and an MCP server listening at path `/mcp`. Joining them gives `https://docs.abc123.tunnel.anthropic.com/mcp`. Each MCP server reached through a Claude Enterprise MCP tunnel gets such an address, entered in one custom connector per server. A further install of the same tunnel doesn't call for duplicates, so servers with existing connectors are left alone. The joined address is the connector URL.